**`"pause_after_compaction": True` and its async tool checks**

`"pause_after_compaction": True`, placed in the `compact_20260112` edit, pauses the request after threshold compaction (Claude API beta, header `compact-2026-01-12`) so that recent turns can be reinserted word for word after the `compaction` block. Async tools, whose calls can still be running at that block, add two checks at every compaction. Keep the original message list if a call was still running at the block, or if a kept message holds a `tool_result` for a call made before the kept messages.

```python
{
    "type": "compact_20260112",
    "trigger": {"type": "input_tokens", "value": 100000},
    "pause_after_compaction": True,
}
```